**`disableWslSessions`**

`disableWslSessions` came to third-party deployments in Claude Desktop v4.23118.0 (2026-11-05), and it could be set only through an MDM (device management) profile. It blocked Code sessions inside WSL, the Windows Subsystem for Linux. Leaving it unset did not open WSL up: on managed devices those sessions stayed blocked. Only a machine-wide value of `false` allowed them.